**Porting thinking settings from Python to other SDK languages**

*Our prototype is Python, but production is Java plus a C# service. Are the Claude thinking fields spelled the same?*

No, the spelling follows the Anthropic SDK you use. Java and PHP share one style, and C# and Go share another:

| Python | Java, PHP | C#, Go |
| --- | --- | --- |
| `thinking` | `thinking` | `Thinking` |
| `budget_tokens` | `budgetTokens` | `BudgetTokens` |
| `output_config.effort` | `outputConfig.effort` | `OutputConfig.Effort` |
| `max_tokens` | `maxTokens` | `MaxTokens` |

The rules hold in every language. The budget field belongs to extended thinking, and Claude 4.7 and later models return a 400 error for it. On those models, use adaptive thinking and control depth with the effort field.